# Four misconceptions about spending on Claude models

**"An upgrade with no accuracy gain is pointless."** Claude Opus 4.8 and Claude Opus 4.7 solved an equal share of Anthropic's 478-problem subset of the SWE-bench Pro coding benchmark. Opus 4.8 did so for 14% less per solved task, priced as a customer is billed. Each model ran once at its shipped defaults, and the subset's scores are not comparable to the public leaderboard.

**"A model that uses more tokens must cost more."** Claude Sonnet 5 spends more tokens on a task than Claude Sonnet 4.6, and it still saved money in those upgrade measurements. The lower price per token more than covered the extra usage.

**"Prompt caching gives a fixed discount."** Anthropic expresses the benefit as a factor. The numerator is the token cost with all input charged at the input price and output left as it was. The denominator is the cost as a customer is metered, with each task's opening request counted as a cache write. Re-pricing the recorded token counts of Claude Opus 5.5 on the same 478 problems gave a factor that grew with the effort level:

| Effort | Factor |
| --- | --- |
| `low` | 2.4 |
| `medium` | 3.3 |
| `high` | 3.8 |
| `xhigh` (one run) | 5.4 |

**"Delegating to another model always lowers the bill."** In an orchestrator design, one model directs the job and passes work to a worker model. On the full BrowseComp set, a hard benchmark for browsing agents, this did not pay. Claude Fable 5 working alone reached the accuracy of the orchestrator configuration measured on that set while costing 22% to 30% less.